**Q: Routing workflow with Claude: where do I start?**

Begin with the categories. A routing workflow classifies user input and then sends it to a specialized pipeline, so the first job is to define the different types of content your application might need to handle.

For a tool that generates video scripts from user topics, the list might be:

- Entertainment
- Educational
- Comedy
- Personal vlog
- Reviews
- Storytelling

These are sample categories for that kind of tool, and your own list should reflect what your application handles. Once the list exists, you can write a specialized prompt for each category and ask Claude to classify incoming topics against it.